# Troubleshooting: Claude never shows my MCP server's form or link

**Symptom.** A remote Model Context Protocol (MCP) server sends an elicitation request (a form or link asking the person for input during a tool call), and nothing appears in Claude.

**What the server sees.** When Claude can't show a request, there are four signs: the call has no `elicitation` capability, `cancel` or `decline` comes back at once, `cancel` arrives when the tool call times out, or no second call comes.

**Check the version.** Forms and links can't be relied on with specification version 2025-11-25 or earlier; the target is 2026-07-28. Claude falls back to the older `initialize` handshake if `server/discover` takes longer than a second or two, or if `2026-07-28` is missing from `supportedVersions`. Some Claude connections use `initialize` without asking, so keep older versions available on the same endpoint, or those connections get no answer.

**Check the client.** On 2026-07-28, these places show requests under these conditions:

- Chat on claude.ai and in the desktop and mobile apps: the call must declare `elicitation`.
- Interactive Claude Code terminal sessions and local sessions in the desktop app's Code tab: the server was added to Claude Code directly.
- Local Code tab sessions with the server added as a connector: the call must declare `elicitation`.
- The Claude Code extension for VS Code: version 2.1.346 or later.

Update the mobile app before testing there, because older versions don't always show a request. Cloud sessions have conditions of their own.

**Check earlier requests.** If previous requests went unanswered while Claude was answering the same message from the person, Claude can cancel a new one without showing it.